An administrator who wants an MCP server block that developers cannot delete should deploy it in Claude Code's managed settings, the ones an organization distributes. Blocks can also be written in user, project or local settings files, and for servers that users add, the entries from all of these files combine with the managed ones into one denylist. The setting that collects these blocks is `deniedMcpServers`.